**A ready-made toolset that Claude uses on its own in a session**

Some developers want Claude to come with tools already provided and to use them autonomously over the course of a session. On Claude Platform, the product that supplies such a built-in toolset is Claude Managed Agents. When the built-in tools don't cover a need, custom tools can be added, and Managed Agents defines its own method for doing so.